Can an older release of Anthropic's Go SDK name a Claude model that launched after it? Yes. Writing the model's id as an ordinary Go string is valid for all models and all SDK versions. A request for Claude Sonnet 5.6, for example, contains this field:

```go
Model: "claude-sonnet-5-6",
```

No special constant or conversion is involved. The reason lies in how the SDK defines its model type: `anthropic.Model` is an alias for `string`.